**What should my Python helper for a Sign in with Claude pushed authorization request hand back to the click handler, and when do I call it?**

Return four values: `state`, `nonce`, `code_verifier` and the `request_uri` from the response. With `httpx`, the end of the helper looks like this, where `body` is the dictionary of request fields:

```python
AUTH = "https://auth.claude.com"

response = httpx.post(f"{AUTH}/v1/oauth/par", json=body)
response.raise_for_status()
return {
    "state": state,
    "nonce": nonce,
    "code_verifier": code_verifier,
    "request_uri": response.json()["request_uri"],
}
```

`raise_for_status()` comes first so that an error stops the flow and the browser isn't redirected. Call the helper on each click of your sign-in button and store its result in that user's session, because the later steps read those values. The feature is a beta service and can change.